An XLSX dataset and an HTML data quality report are what a user of Claude for Manufacturing gets after asking for plant exports and connector data to be pulled together. The XLSX file holds the joined working dataset, and the HTML file is the report that accompanies it. Both come from `data-consolidate`, the skill in Anthropic's plugin that joins the plant's sources.